**When an approved MCP server changes**

A Model Context Protocol (MCP) server that has already been approved can later alter a tool, a schema or its behavior. Such a change might be classed as a security event, a case for re-approval, or a matter of versioning. Working through that classification is in scope for the MCP Security Interest Group, under the name runtime drift and post-admission change.